**Q: My understanding is that when an eligibility question is close, the claude-for-legal invention screen won't decide it and hands it to a specialist instead. Is that correct?**

Yes. The `/ip-legal:invention-intake` skill in the ip-legal plugin instructs Claude to give anything borderline on § 101, the US subject-matter eligibility standard, a 🟡 verdict, which in the skill means flagged for a further look. The verdict carries the note "§ 101 — route to specialist for Alice/Mayo analysis." The skill gives its reason plainly: "A non-specialist should not call a close § 101 question." That fits how the skill describes itself, as a first-pass screen by a non-specialist rather than a patentability opinion.